# Name, Description or Metadata: Choosing a Field for a Memory Store

A memory store in Managed Agents (Claude API beta on Amazon Bedrock) is a named container for agent memories, attached to a session through `resources[]` by its `id`. When you create one, three body fields accept text, and each suits a different job.

| Field | Intended for | Limits |
|---|---|---|
| `name` | A human-readable label, shown to the agent | 1 to 255 characters, no control characters |
| `description` | An account of the contents, shown to the agent | Up to 1,024 characters |
| `metadata` | Key-value pairs for your own use | 16 pairs at most, keys up to 64 characters, values up to 512 |

**If the text is a short label,** put it in `name`. The agent sees the name in any session that attaches the store. Two stores may carry the same name, since names don't have to be unique.

**If the text explains what the store holds,** put it in `description`. This optional free-text field is also shown to the agent in sessions that attach the store, so write it with the agent as the reader. "Per-user preferences and project context." tells the agent what it will find there.

**If the text is bookkeeping for your application,** such as a team label or an environment tag, put it in `metadata`. The field is optional and its values are strings.

**If you need to refer to one specific store,** use none of the three. Attaching a store to a session takes the `id` returned at creation.